A Zoom Contact Center iOS app should not be written as though there will only ever be one engagement. Each active engagement needs its own isolated service/channel state, and a context-switch event should leave drafts and chat workflow state intact. The key to track that state by is `engagementId`. These three pieces of advice make up "Confirm Event/State Handling", step 4 of the Contact Center iOS runbook in the partner-built Zoom plugin in Anthropic's anthropics/knowledge-work-plugins repository.